**Q: We've been using Risotto for a while and rely on its automation tools. If I add the Risotto plugin to Claude, how does Claude see which ones exist and run one?**

Two tools in the Risotto plugin for Claude handle this. The first, list_tools, lists Risotto's automation tools, and the second, execute_tool, runs one. They correspond to the statement in the plugin's Claude marketplace listing that users can run automation tools directly from their AI workflow. Both are separate from the plugin's runbook tools, such as list_runbooks and get_runbook, which appear under their own names in the listing's tool list. The listing also says that scoped permissions and full audit logging are built in.